**Four misconceptions about evals of Claude API applications**

An eval scores variants (models, prompts or configurations) on a fixed set of cases, using a grader that turns each output into a score. The beliefs below sound reasonable and produce misleading results.

**"A strict string match is the most objective grader."** It rejects correct answers over presentation. `4.0` fails against `4`, `1,000` against `1000`, `Paris` against `paris`. Trailing whitespace, an attached unit, a markdown fence or a framing sentence such as "The answer is 4" each cause the same false failure.

**"The agent should make the same tool calls as my reference solution."** Whether the grader is an exact match, a unit test, an end-state check or an LLM judge, its job is to confirm that the answer is correct and appropriately grounded. Insisting on one tool-call order, one phrasing or one intermediate step fails a model that solved the task by another valid route.

**"Latency is the time from first attempt to final answer."** That span includes the client's retries and the backoff sleeps between them. Measured this way, the variant unlucky enough to meet more transient errors looks slower, though the model is not the cause. The model-latency column should hold the duration of the final successful request only.

**"The order in which variants run makes no difference."** Prompt caching makes order matter. If one variant benefits from a warm cache and another runs cold, part of the cost and latency gap is an artifact of scheduling. Compare the share of cache-read tokens between the variants, and flag the comparison when it differs materially.